A museum's exhibit labels come out of a script, and the curator keeps finding captions that differ slightly because each one was formatted by hand in the code.

Named styles solve this in the `docx` JavaScript library, and the docx-js.md tutorial in the Resume Generator demo of Anthropic's claude-agent-sdk-demos repository recommends them over inline formatting for consistency. Custom styles carry IDs of the author's choosing. Whole-paragraph styles go in `styles.paragraphStyles` and are applied on a `Paragraph`; styles for a few words go in `styles.characterStyles` and are applied on a `TextRun`.

```javascript
paragraphStyles: [{ id: "myStyle", name: "My Style", basedOn: "Normal",
  run: { size: 28, bold: true, color: "000000" },
  paragraph: { spacing: { after: 120 }, alignment: AlignmentType.CENTER } }],
characterStyles: [{ id: "myCharStyle", name: "My Char Style",
  run: { color: "FF0000", bold: true, underline: { type: UnderlineType.SINGLE } } }]

new Paragraph({ style: "myStyle", children: [new TextRun("Custom paragraph style")] })
new TextRun({ text: "custom char style", style: "myCharStyle" })
```